Tobias is a backend engineer at a logistics firm, and he is wary of formats that belong to one vendor. His team wants Claude on Amazon Bedrock to call their parcel-tracking function, and he assumes he must learn a notation made up just for AI in order to describe the function's inputs.

The format he needs is JSON Schema, and it was not invented for AI tools. JSON Schema has been around for years as a standard way to validate data. In tool use with Claude on Amazon Bedrock, the same standard describes a tool function's arguments, so that Claude knows what the function expects. Tobias writes a schema for the tracking function's arguments and places it below the tool's name and description, which are the parts that help Claude understand when to use the tool.